**Five principles for rolling out Claude**

*What do the companies that get value from Claude quickly do differently?*

Claude Academy's rollout playbook points to five principles:

1. **Executive sponsorship** is visible and sustained, going beyond a kickoff email.
2. **First experiences are curated**, so users are guided to high-value use cases instead of experimenting blindly.
3. **Connectors are enabled early.** Connectors give Claude access to tools your teams use, and the aha moment comes sooner once Claude reaches them.
4. **The champion network comes first**, because every team needs a person who can demo, troubleshoot and evangelize.
5. **Governance is defined upfront**, with connector approval, skill creation and access policies in place from Day 1.